PicPay's plugin on the Claude marketplace lists four Open Finance tools, recognizable by the prefix `open_finance_`:

```
open_finance_connected_accounts_list
open_finance_prepaid_transactions_list
open_finance_credit_card_transactions_list
open_finance_prepaid_balance_get
```

The names refer to connected accounts, prepaid transactions, credit card transactions and prepaid balance. They are the last four entries in the plugin's list of 17 tools at claude.com/marketplace/plugins/picpay.